The web troubleshooting guide in the Video SDK skill of the partner-built Zoom plugin (repository anthropics/knowledge-work-plugins) opens with a quick diagnostic checklist of six points. It asks whether the app followed the lifecycle `createClient() → init() → join() → getMediaStream()`, whether `getMediaStream()` ran only after `join()` completed, and whether the app listens for `peer-video-state-change`. The remaining three points ask whether `attachVideo()` is used in place of the deprecated `renderVideo()`, whether the user granted camera and microphone access, and whether the browser is a supported one.